**`executable: "node"` as the fix for a Claude Agent SDK spawn failure**

The `executable` option of `query()` tells the Claude Agent SDK for TypeScript which Node.js binary to use for its Claude Code subprocess. Setting it to `node` is the solution that the SDK's Hello World example gives for the error "Failed to spawn Claude Code process: spawn node ENOENT". The setting sits next to any other options:

```typescript
options: {
  executable: "node",
  // ... other options
}
```